**Timing a Managed Agents thread**

Three timing questions about a Managed Agents session thread have separate answers in the Claude API's beta thread object. How long it actually ran, with idle time left out, is `active_seconds`. How much time has passed since creation is `duration_seconds`, which for an archived thread stays fixed at the final update. How long it took to start running is `startup_seconds`, and child threads report zero since they begin immediately. All three belong to `stats`, an object that remains null before the thread first changes status.